Lucía already marks reusable prompt portions when she calls the Claude API directly. Moving part of her app into an MCP (Model Context Protocol) server, she wondered whether she could mark the same spots when the server asks the client's model for a completion, which MCP calls sampling.

SEP-1577, Sampling With Tools, created 2025-09-30, did not provide that. Among its out-of-scope follow-up options for cache awareness, it floated implicit caching guidelines written as SHOULD recommendations, and explicit cache points with TTL (time-to-live) semantics modeled on the Claude API. The explicit route is the one resembling Lucía's habit. The SEP called it easy for at least one implementor, Anthropic, and cautioned that approval would be unlikely if others found it hard to build. Lucía should treat both as ideas the SEP recorded, not features it introduced.